"We have dashboards everywhere, so why is order chasing still manual?" a chief operating officer asks after another automation project stalls. Anthropic's case study of Duvo, a builder of AI agents for retail and CPG operations, says a missing dashboard is not the blocker. It lists other reasons. The work spans systems that don't connect, and no two companies use the same stack. Traditional automation then stalls for three causes: clean APIs do not exist, the IT backlog runs years long, and every exception calls for judgment. Marek Paris, Duvo's co-founder and CPTO, said that nobody had automated these processes before because "the work crosses too many systems." He also said the real process lives in people's heads, such as knowing which supplier needs chasing.